Short on time, a plant owner types "build it and go straight to the price" when handing over a new drawing, then is surprised that Claude stops to display the model. The Claude for Manufacturing plugin's rfq-to-quote skill intends this. Gate 3 is the stop where an estimator confirms or corrects the internal model of the part, and the turn that shows the model does not also confirm it. The owner's request came before the model was on screen, so it counts as generic continuation and not as a Gate 3 yes. A yes covers what was shown, and nothing had been shown yet. The owner can look at the model and confirm or correct it. The separate route is an explicit override, which is recorded and leaves the hours labelled as resting on an unconfirmed model.